A chemistry homework tutor runs on a Claude model with preserved thinking and condenses long problem sessions. The developer found two sloppy paths in the history code and wants to know what each costs beyond a missing summary or repeated messages.

The tutor uses on-demand compaction (Claude API beta, header `compact-2026-09-04`), where a signed `compaction` block is swapped in for the messages it summarizes. On models with preserved thinking, both kinds of faulty swap invalidate thinking:

- When a request leaves the block out, thinking produced since the swap is invalidated. Earlier thinking is invalidated as well, unless the full history is resent.
- When summarized messages are left in, the thinking they already contain is invalidated, along with the thinking that comes after them.

Either mistake can pass without an API error. The tutor avoids both by removing exactly the summarized messages and sending the block first on every later request.